**Q: We run Claude Code against Bedrock. Which setting picks the startup model, and which one handles our ARNs?**

They are two different keys. The `model` setting changes the model that Claude Code starts with. The `modelOverrides` setting maps model IDs to your provider's own IDs, and Bedrock ARNs are one example of such provider IDs. So the choice of startup model goes in `model`, and the mapping to your ARNs goes in `modelOverrides`.

Either key can be placed in any settings file: the user file `~/.claude/settings.json`, the project file `.claude/settings.json`, the local file `.claude/settings.local.json`, or the managed settings that your organization deploys.